**Is a task description enough for `user.define_outcome`?** *I wrote a detailed `description` and figured the agent had all it needed.*

A description alone is not enough. In Claude Managed Agents (beta), the `user.define_outcome` event pairs the `description` of the task with a `rubric`, and the rubric is required. It takes one of two shapes: inline text as `{type: "text", content}`, or a file referenced by ID as `{type: "file", file_id}`. Here is the file form:

```json
{
  "type": "user.define_outcome",
  "description": "Build a DCF model for Costco in .xlsx",
  "rubric": { "type": "file", "file_id": "file_01..." },
  "max_iterations": 5
}
```

To write the criteria inline, change the rubric's `type` to `"text"` and supply `content` in place of `file_id`. Unlike `rubric`, `max_iterations` can be left out; it defaults to 3.